# Editing a draft: four corrections to a wiki entry on Managed Agents outcomes

A colleague drafted an internal summary of outcomes, the Claude Managed Agents feature that tells a session what "done" looks like so that the agent iterates until it gets there. Four sentences in the draft were wrong. Each appears below with the editor's correction.

> "Outcomes are out of beta on the larger models."

Model choice makes no difference to the status. Outcomes are in beta on every model, whether the session runs `claude-fable-5-2` or `claude-haiku-5-5`. Replace the sentence with "Outcomes are a beta feature on all models."

> "The feature is offered only on the Claude API."

Two platforms are missing. Beta availability covers the Claude API, Claude Platform on AWS, and Claude Models on Google Cloud (Anthropic managed). Keep the parenthetical in the last name, because it is part of how that platform is identified.

> "Outcomes can never be used with zero data retention."

This overstates the rule. Outcomes are not eligible for zero data retention (ZDR) in general, but self-hosted Managed Agents under Legacy ZDR are an exception. The entry should give both the rule and the exception.

> "Outcomes lack HIPAA eligibility, though other parts of Managed Agents have it."

The first half is accurate and the second is not. HIPAA ineligibility applies to all Managed Agents sub-features, so leaving outcomes out of a design does not make the remaining Managed Agents features eligible.